**Q: My widget links out to our website, and I'd like users to get there without a confirmation popup each time. What does the Claude connector directory expect here?**

The directory checklist in the `build-mcp-app` skill, from the `mcp-server-dev` plugin in anthropics/claude-plugins-official, has two requirements for external links in MCP app widgets. The widget must open them with `app.openLink`. You must also declare each link origin in the connector's *Allowed link URIs* setting, and that declaration is what lets the link skip the confirm modal. The checklist's example of an origin is `https://api.example.com`. If your widget links to several origins, each one needs to be declared. External link handling is one of the checklist's hard review criteria for a remote MCP app submission.